**Q: Do I have to build a classifier to vary Claude's effort turn by turn?**

Only if your application doesn't already know what kind of task each turn is. Per-message effort on the Claude API, where it is accepted, lets routine user turns run at a lower setting and harder ones at a higher setting while keeping the cached prefix. Your application still has to sort the turns.

If the task type is known, for example because a user chose "debug this" and not "quick question" in your interface, route on that. Otherwise a classifier can make the call, but its own cost and its mistakes both count against the saving. Whichever method you choose, validate per-turn effort on your eval before relying on it.